Priyanka has taken over an internal research assistant from a colleague and wants to check, through Terraform, which permission rule governs the agent when it fetches web pages. The assistant is a Managed Agents agent on Amazon Bedrock, so she looks it up with the `anthropic_beta_bedrock_agent` data source of the Anthropic Terraform provider, which is in public beta.

The block she needs is the permission policy for tool execution on the web_fetch tool:

```
tools.agent_toolset_20260401.configs.web_fetch.permission_policy
```

It holds three nested attributes: `always_allow`, `always_ask` and `auto`. The schema documents no fields inside any of them, so Priyanka has no deeper settings to inspect beneath those three names. The whole block is read-only, which means this data source reports the agent's policy to her but offers no argument for changing it.